**Where signing keys for a Claude connector's assertions come from**

Keys for verifying an identity assertion never come from the JWT's own header; a key or key URL found there is disregarded. They come from the `jwks_uri` listed at `<iss>/.well-known/openid-configuration`, once that document's `issuer` is shown to equal `iss`. Read `issuer` and `jwks_uri` yourself for a Claude issuer, since what it serves falls short of a complete OpenID Connect configuration. Pinning a key is ruled out. Caching follows the response headers, and an unrecognized `kid` triggers a new fetch. This procedure is the Keys check of Enterprise Managed Auth, available on Claude Team and Enterprise plans.